**Turning on fallback credit and where it runs**

A developer who wants a cache credit when retrying a refused Claude request on another model uses fallback credit, which is still in beta. It is offered on Microsoft Foundry, on Claude Platform on AWS, on Amazon Bedrock and its bedrock-runtime variant, on Claude Models on Google Cloud (whether Google managed or Anthropic managed), and on the Claude API itself. None of these platforms offers it outside beta. Requests opt in with this beta value:

```text
fallback-credit-2026-07-01
```